# Worked Example: Handing a Bug to Claude Tag

Priya's team has discussed a bug in an earlier Slack thread. In a public channel she links that thread and tags Claude in through Claude Tag:

```text
@Claude take over the bug in the thread linked above. Fix it and open a draft PR.
```

She doesn't retell the history. Claude reads the thread it is tagged in, can search the workspace's public channels, and works with the channel's connections (the tools an admin linked for the channel), so a link and a one-sentence outcome are enough.

Marcus sees Claude's early draft in the thread and replies with a detail that Priya didn't know. Replies like his are how Claude Tag work moves: a teammate can add context, redirect the approach or pick up the result in a thread that someone else started. The rough draft was more useful in the thread than a polished one would have been in a DM.

Priya next wants the on-call rotation, a Slack user group, to hear about the fix. She asks Claude to notify the group. Claude mentions it, and Slack notifies the members. Had she asked only for the handle to be included, Claude might have written it as plain text, and nobody would have been notified.

Claude also mentions Dana, who hasn't joined the channel. Slack handles this like any app-posted message, so Dana is notified in her Activity view because the channel is public. In a private channel she would have received no notification and could not have seen the message until someone invited her.